`metadata` on a memory store, as documented for the Anthropic Terraform provider's `anthropic_beta_memory_store` data source, is a map of strings holding key-value pairs for the owner's own use, for example the end user that the store belongs to. A store has at most 16 pairs. Keys are 1 to 64 characters long, and values are at most 512 characters. Lists can't be filtered by metadata.